**Choosing a JSON Schema validator for an MCP implementation**

A developer building a Model Context Protocol (MCP) implementation that validates embedded schemas, such as a tool's `inputSchema` or `outputSchema`, should pick a JSON Schema validator library that is well maintained. The library should then be kept up to date, like every other dependency. This guidance accompanies the decision to treat JSON Schema 2020-12 as MCP's default dialect, and it is stated in the Final proposal SEP-1613 (created 2025-10-06).